A graduate student is proofreading her thesis. Chapter 5 uses a formula from chapter 2, and she no longer remembers whether chapter 2 proved it for every case or for one simple family.

The math-olympiad plugin, in Anthropic's claude-plugins-official repository on GitHub, has a check for this in its reference file `verifier_patterns.md`, a list of mental checks for a proof verifier that has no tools, only reasoning. Pattern 23, "Formula's scope never stated", asks of any identity used in a proof whether it was proved for the general case or for a special case that the author silently generalized.

Running it takes three steps. She traces the identity to where it was first introduced, notes the standing assumptions there, and checks that those assumptions still hold at the point of use in chapter 5.